When the `ant` shell loop that reads events from a Claude Managed Agents session (beta) exits, the agent's work is not necessarily finished. The loop, built on Anthropic's `ant` CLI, stops in two cases: the session terminates, or it goes idle for the first time. An idle session may simply be waiting for the user to act, and the loop leaves anyway. A single `case` pattern on the event type accounts for this behavior:

```sh
session.status_idle|session.status_terminated) break ;;
```